A consultant has a working integration for a client on Atlassian's hosted Jira. A second client runs Jira Server/Data Center, and he wonders whether the same calls will carry over unchanged.

They will not. The endpoint reference in the jira-api skill of claude-tag-plugins targets Jira Cloud and names four differences for Server/Data Center. The API path is `/rest/api/2/` rather than Cloud's `/rest/api/3/`. Authentication is Basic auth with username and password, or a PAT (personal access token) sent as `Authorization: Bearer`, where Cloud uses an email and API token. The `description` field and comments are plain text in wiki markup, not ADF, the format Cloud uses. Users are identified by `name` instead of `accountId`.

For the second client he needs to change the paths, credentials, text bodies and user identifiers.